**I assumed I could read what one Claude Code session said to another straight out of the Compliance API activity. Which field has the body?**

None does. The `ccr_cross_session_message_accepted` activity, returned by `GET /v1/compliance/activities` when a message from a user's Claude Code cloud session is accepted into another of their sessions that requires a trusted device, does not record the message text. What it gives you are identifiers. `message_id` points to the message as it appears in the receiving session's transcript and looks like "csev_01HX...". `sender_session_id` names the session that sent it and `target_session_id` names the one that received it, both in the form "cse_01HX...".